Many customers have already invested in tooling and want to keep using it, even while seeking help with building automations. That is how Senior Product Marketer Olivia Johnston explained why her company gives people the flexibility to pick a favorite coding agent. The company is Warp, whose agentic development environment leaves the choice of model and coding agent for a task to the user.